A researcher runs literature-summary jobs overnight and wants each one to carry an allowance measured in tokens. Until now he has been adding up token counts in his own script.

The Python Agent SDK provides `task_budget` in `ClaudeAgentOptions`, an API-side token budget. He passes a dictionary with an integer `total`. The budget is sent as `output_config.task_budget` with the `task-budgets-2026-03-13` beta header. The option defaults to `None`.

```python
from claude_agent_sdk import ClaudeAgentOptions

options = ClaudeAgentOptions(
    task_budget={"total": 200000},
)
```

This differs from `max_budget_usd`, which stops a query when the client-side cost estimate reaches a value in US dollars. Since he thinks in tokens and wants the budget on the API side, `task_budget` is the option that fits.